**Okay, I flipped on the computer use toggle in Claude Desktop and nothing happened. Does Claude now have free rein over all my apps, or do I need to do something else?**

Turning on the toggle doesn't grant Claude access to your apps, and you have two more steps. Open Cowork or Claude Code in the desktop app and start a session. Then ask Claude for something that involves an app on your computer, such as opening your phone simulator to find UX issues in an app you developed. Claude asks for permission to access that app, and you must approve before it proceeds. Computer use is in beta on Pro, Max, and Ultra plans, and it needs your computer awake with Claude Desktop open.